A quarterly reminder at a laundromat franchise says "change the Claude link secrets," without naming them. The developer who inherited the machine-status assistant has to work out which secrets are meant and whether waiting for the reminder is always acceptable.

The link is an MCP tunnel on Claude Platform (research preview), and two credentials need rotating: the server certificate and the tunnel token. In normal operation, both are rotated on a regular schedule, so the reminder should name them explicitly. Suspected compromise overrides the calendar, and rotation then happens immediately.

If the developer believes the tunnel token, the TLS keys or the proxy host has been compromised, the full breach-response procedure applies, including archiving the tunnel and re-provisioning a fresh one. Claude Enterprise has separate steps for tracking expiry dates.